A startup's sole backend developer has two jobs today: a change whose steps he already knows, and a problem where he cannot yet picture the solution. He wants to know which deserves the more capable model. Nate Schmidt, who evaluates models at Cursor, has a rule for choosing Claude Fable 5 over cheaper, less intelligent models. In Anthropic's July 2026 customer story he says: "If you have a good sense of what the path from A to B looks like, you might not need Fable. If you're at A and you have no idea where B is, Fable is an excellent choice." By Schmidt's rule, the familiar change might not need Claude Fable 5, and the open-ended problem is where it fits.